**Q: Listing app-defined content in Confluence Cloud. I have to pass `type`, correct?**

Correct. Custom content means content types defined by apps, and it is handled by `GET/POST /api/v2/custom-content`. The confluence plugin's API reference in Anthropic's claude-tag-plugins repository marks the `type` parameter as required there. The endpoint also accepts `space-id`.

Filtering by page uses a different path, nested under the page, and a single item has its own path for reading, updating and deleting:

```
GET/POST        /api/v2/custom-content              type (required), space-id
GET             /api/v2/pages/{id}/custom-content   per-page filtering
GET/PUT/DELETE  /api/v2/custom-content/{id}         one item
```

All of these paths are relative to the site's `/wiki` root, such as `https://your-domain.atlassian.net/wiki`.